`disabledMcpServers` and `enabledMcpServers`, the two per-project lists in `~/.claude.json`, cover disjoint sets of MCP (Model Context Protocol) servers. Claude Code consults exactly one of them for each server, so neither list overrides the other. An entry in the wrong list does nothing: Claude Code ignores a regular server added to `enabledMcpServers`, and it ignores a default-off built-in server added to `disabledMcpServers`.